The `search` skill of Anthropic's enterprise-search plugin has Claude parse each query for five things. Intent is what the user is after: a decision, a document, a person, a status update or a conversation. Entities are the people, projects, teams and tools mentioned. Time constraints are recency signals such as "this week", "last month" or specific dates. Source hints are references to particular tools, such as "that email" or "the doc". The fifth item is any explicit filter written into the query.